**Headers for Delete User Profile (Claude API)**

The Claude API's Delete User Profile endpoint, `DELETE /v1/user_profiles/{user_profile_id}`, accepts two optional headers, `anthropic-version` and `anthropic-workspace-id`, and each takes a string. A request can carry the version header as `anthropic-version: 2026-10-21`. In the Claude Platform on AWS form of the call, the workspace header is filled from an environment variable:

```bash
-H "anthropic-workspace-id: $ANTHROPIC_AWS_WORKSPACE_ID"
```